A structurer at a private bank is preparing a client proposal containing a contract that stops existing if the market touches a set level. She needs its cost and its sensitivities, and she doubts that a tool for plain calls and puts will cover it.

The `option_value` tool on LSEG's LFA MCP Server goes beyond plain contracts: it values vanilla, barrier, binary and Asian options, and hers is a barrier option. It returns the premium, risk metrics and full Greeks, the sensitivity measures delta, gamma, vega, theta and rho. To see what can be priced, she has the companion tool `option_template_list`, which lists the option templates available for pricing. The LSEG Financial Analytics Plugin groups the two tools in its Options category, with the placeholder `~~options`.